Giving individuals control over what can access their data is the right goal for a consumer application, and it is achieved when every user grants access personally, one server at a time. That arrangement is how a standard Model Context Protocol (MCP) deployment works: the user authorizes the MCP client separately for each MCP server. Inside an enterprise, however, such independent authorization produces friction and leaves security gaps. MCP offers the Enterprise-Managed Authorization extension for that setting.